A timeout handler that marks a tool call as failed but has no output to forward must still write a description, such as "The database query timed out." The Claude Messages API requires this in the `content` of every `tool_result` that has `status: "failed"` (the async tools field) or `is_error: true`. Omitting `content` and sending it empty are both rejected before Claude is called. The 400 `invalid_request_error` reads ``content cannot be empty if `is_error` is true``, whichever of the two fields marked the failure.